More reliable calls and more graceful error recovery are what a developer gains by giving Claude an interface that it already expects. A homemade file-editing tool may do the same job as `text_editor`, but the exact `text_editor` signature was used in the thousands of successful trajectories on which Claude has been optimized. The same holds for `memory`, `bash`, `computer` and `browser`. On the Claude API these are the Anthropic-schema tools, and their schemas are described as trained-in.